**The National Domestic Workers Alliance already ran trainings and had sample contracts. What gap was it trying to fill with an AI tool?**

The gap was timing and reach. Over decades, the National Domestic Workers Alliance (NDWA) built know-your-rights trainings, sample contracts, and one-on-one guidance, but Anthropic's case study notes that this knowledge can't always get to a worker when she most needs it, alone and unsure, often late at night. The stakes in those moments are high. Ai-jen Poo, NDWA's president and co-founder, called domestic work a "wild west" with no clear work agreements and little job security. As she put it, "Every time you're asking for something, you are risking potentially losing your job." Ask Aya, NDWA's tool built on Claude, is meant to bring that collective wisdom to a worker in such a moment.